**Q: How long is a vendor's Verification Portal link good for? I wanted to bookmark it while Legal digs up our registration number.**

A bookmark won't help, because the link stops working after about an hour. It's the link that a software vendor hands you so your company can apply to Anthropic for zero data retention or Enterprise Frontier Safeguards (EFS, in beta) on the Claude requests you send through the vendor's product. It opens the Verification Portal, Anthropic's site for applying to programs. Collect the details from Legal, Finance and your other teams first. When you have them and are ready to sit down and apply, ask the vendor for a fresh link and open it within that hour.